**Q: Hi! I'm a second-year undergrad and I love getting people together to make things with AI. If I joined Anthropic's campus program, what would I actually be doing?**

You would lead a Claude Builder Club, the undergraduate track of Anthropic's Claude campus program. You collaborate with Anthropic to set up a club for AI builders on your campus and then run it. The work includes organizing workshops, both technical and non-technical, that feature Anthropic guest speakers, and putting on hackathons and demo nights for student builders. Club leaders also keep members supplied with regular updates, tips and resources such as API credits. Anthropic aims the track at undergraduates who are passionate about bringing AI fluency to their campus. The program is closed for Fall 2026.